Keep disabled is the option in Organization settings > Capabilities that holds back unified Claude, the merged chat and Cowork experience, for a Claude Enterprise organization. It matters because unified Claude turns on by default when admins take no action. Admins select Keep disabled if their security review won't be finished in time. To schedule the rollout, they plan backward from the default-on date and the cutoff given in their general availability email.